**The Subagent Selection Guide in Anthropic's Email Agent Demo**

Anthropic's GitHub repository anthropics/claude-agent-sdk-demos includes an email-agent demo, a demonstration email client powered by Claude. It is intended for local development only and should not be deployed to production or used at scale. The demo has a project file at `email-agent/agent/CLAUDE.MD`, titled "Email Agent Subagent Selection Guide". The file helps the demo's agent pick the appropriate subagent for an email-related task. A subagent here is a helper agent that is specialized for specific types of operations and follows its own workflow.

The guide lists one available subagent, inbox-searcher. It describes inbox-searcher as an email search specialist that finds relevant emails through iterative searching.

The agent is told to use inbox-searcher when the user asks to find specific emails or types of emails. It is also the choice when a complex search on several criteria is needed, or when emails have to be discovered through progressive refinement. Looking for emails related to a topic, a sender, a date range or content is another case. The last case is a comprehensive search across the entire email history.

The file ends with three best practices. The first is to choose the right agent, since each agent is optimized for specific tasks. The second is to provide context, which means giving agents clear instructions about what is being looked for. The third is to format output properly, using markdown and email ID references for clarity.